A tenant administrator who wants to get back into unfinished setup in Claude for Government should go to the tenant admin pages. If sign-in led to some other view, the links in the footer lead to the tenant view. While any required step remains undone, the top of those pages carries a banner whose button launches the tenant setup wizard. That banner is labeled **Resume setup**.